A lab manager returned from lunch to find that the agent's question about sample naming was no longer open, although nobody remembered answering it. She asks the developer for a log that separates real replies from questions that closed unattended.

The Claude Agent SDK for Python marks the difference in the output of `AskUserQuestion`, the built-in tool that asks the user clarifying questions during execution. The `afkTimeoutMs` key is set when the dialog auto-resolved, and its value is the number of milliseconds of user inactivity after which that happened. The key is absent when the user answered. The developer can test for it in `UserMessage.tool_use_result`.

```python
idle_ms = result.get("afkTimeoutMs")
if idle_ms is not None:
    print(f"Auto-resolved after {idle_ms} ms of inactivity")
else:
    print("Answered by the user")
```